# Reading the output of `claude plugin details` in Claude Code

A Claude Code plugin can bundle several kinds of components, and it can add tokens to your sessions. The shell command `claude plugin details <name>` reports both. You run it outside a Claude Code session, and `<name>` is either the plugin's plain `name` or the qualified form `name@marketplace`. The plugin has to be loaded, meaning installed, found in a skills directory, or supplied through `--plugin-dir` or `--plugin-url` in that command.

```bash
claude plugin details formatter
```

The report opens with four identifying items: the plugin's name, version, description, and source. Labeled sections follow.

**`Component inventory`** enumerates what the plugin contributes. It covers five component types: skills, agents, hooks, MCP servers, and LSP servers.

**`Permissions`** describes what the plugin is set up to run. It names the tools that the plugin's skills and commands pre-approve, the shell commands those skills and commands run, and the plugin's hook commands. This section has two prerequisites: Claude Code v2.1.349 or later, and feature-flag fetching.

**`Projected token cost`** gives the always-on tokens, which are the tokens the plugin adds to every session.

**`Per-component (rounded)`** breaks the cost down. Each skill, agent, and command gets an always-on estimate and an on-invoke estimate. A plugin with no skills, agents, or commands gets no such section, so its absence from a report is expected in that case.

The inventory and the per-component breakdown cover different lists. Hooks, MCP servers, and LSP servers appear in `Component inventory`, while the per-component estimates are given for skills, agents, and commands.